**Q: Do I have to host an MCP server on a separate box? The word "server" makes me assume so.**

You don't. The most common Model Context Protocol (MCP) setup puts the MCP client and the MCP server on the same machine, and the two talk through standard input/output.

Picture an application server that answers questions with Claude. It contains the MCP client, the component that handles communication with MCP servers. A GitHub MCP server runs locally next to it, and messages travel in both directions over standard input/output.

This arrangement is the usual one, but it is not required. MCP is transport agnostic, so a client and server can also connect over network protocols such as HTTP or WebSockets.